Day-to-day rotation talk and a team's incoming alerts belong in a standing Slack channel, and a workspace usually ends up with several of these, one for each team or rotation. The claude-tag-oncall plugin for Claude Tag calls that an oncall or monitoring channel. A short-lived channel opened for one incident, or a shared alerts feed, gets no manual setup at all; in the plugin's terms, that is an incident channel.